**`context: fork` and `agent` in skills**

`context: fork` is a skill frontmatter entry in Claude Code that runs a skill or slash command in a forked sub-agent context. It was added in version 2.1.0 on January 7, 2026. The same release added support for an `agent` field in skills, which specifies the agent type used for execution.

```yaml
context: fork
```